# Code review: saving files from a Compliance API export

The Python function under review stores claude.ai chat files that a Claude Enterprise organization downloads through the Compliance API. `entry` is one item of a message's `files` array, and `body` holds the downloaded bytes.

```python
def save(entry, body, out_dir):
    path = os.path.join(out_dir, entry["filename"])
    with open(path, "wb") as f:
        f.write(body)
    return entry["mime_type"]
```

**Where the name comes from: approved.** The `filename` field from the chat messages response or from Get file metadata is a valid choice for a script, and so is decoding `filename*` from `Content-Disposition`. Replacing this function with `curl -J` wouldn't name the files, because `--remote-header-name` ignores the `filename*` form that these downloads send. With curl, pass `--output`.

**How the name is used: must change.** The value goes into a path unchecked. Treat it as untrusted by dropping directory parts, restricting the characters, and refusing a leading `-` or `.`:

```python
import os, re

def safe_name(raw):
    name = os.path.basename(raw.replace("\\", "/"))
    if not re.fullmatch(r"[A-Za-z0-9._ -]+", name) or name[0] in "-.":
        raise ValueError("unsafe file name")
    return name
```

The character set is this project's choice. Adjust it to what is safe on the target filesystem.

**The returned type: must change.** Callers use the return value to pick a parser. The `mime_type` field, the file name and the `Content-Type` header can all still name the uploaded document's format when the stored content is something else, such as extracted text. Detect the format from `body`. The entry's `size_bytes` and `md5` describe the stored content, so compare them with the download and not with the user's original file.